Where the thinking binding controls beta is not offered, a Claude API request should not carry `thinking.block_binding`. The fallback there is strip-and-retry: remove thinking blocks from the history after an `Invalid signature in thinking block` error, then resend. Where the beta is offered, the field still fails with the 400 `block_binding: Extra inputs are not permitted` if the request omits the beta header. The header value to add is `thinking-binding-controls-2026-08-01`.